Code Review, the Claude Code feature that reviews pull requests, can be customized by committing instructions to the repository it reviews. The instructions go in `CLAUDE.md` (Code Review also reads `AGENTS.md` files) or in `REVIEW.md`. A team does this to reduce the volume of nit comments, to stop comments on generated files, or to add a rule that it cares about.